Suppose a support team receives a large volume of tickets and wants Claude to categorize each one and direct it onward. Anthropic documents best practices for this job, covering both classification and routing of customer support tickets at scale. A developer finds them in the ticket routing guide on Claude Platform, at https://platform.claude.com/docs/en/about-claude/use-case-guides/ticket-routing.